The social-workflow component is part of AI Social Hub by MakeBox, a plugin in the Claude marketplace. It helps an authorized AI Social Hub & CRM user manage four kinds of work: social content, customer conversations, bookings and sales. That help has a limit, since it applies where the plugin's connector exposes those tools.